# Test plan for a Messages API wrapper that targets `claude-fable-5-2` and `claude-mythos-5-2`

These tests guard an internal wrapper that builds Messages API requests. The two models follow the same request rules, so run the suite for both IDs.

**Group A: the wrapper never builds a rejected request.** Each shape below returns a 400 error, so assert that it is absent.

1. `thinking: {type: "disabled"}`.
2. Manual extended thinking, `thinking: {type: "enabled", budget_tokens: N}`.
3. A prefilled assistant message. Assert that the steering text now appears as system prompt instructions.
4. A forced tool call, `{type: "any"}` or `{type: "tool", name: "..."}`. The allowed tool choices are `{type: "auto"}`, which is the default, and `{type: "none"}`.

Also assert that `temperature`, `top_p`, and `top_k` are omitted, since certain values return a 400 error.

**Group B: reasoning survives a handoff.** A success status proves nothing here, because both losses happen without an error.

1. *Model switch.* Some switches drop the conversation's reasoning, such as going back to Claude Fable 5.1. For every route that moves a conversation to or from a 5.2 model, record that someone checked whether that switch keeps the reasoning.
2. *Account switch.* Thinking blocks work only in the producing account or one linked to it. Replay a conversation from an unlinked account with the `thinking-binding-controls-2026-08-01` beta header. Expect the request to succeed, and expect one `input_transformations` entry for each dropped block with `reason: "organization_binding_mismatch"`.

Run the account test on the Claude API or Claude Models on Google Cloud (Google managed), the platforms where that reporting applies.